Claude Mythos 5 was being built into third-party security products as of August 21, 2026, when Anthropic said it was working on this with its cybersecurity technology and services partners. Many of those partners had already built cyber products on Claude Opus that help security teams triage alerts, identify threats and remediate vulnerabilities. Anthropic described the work as early. It argues that integrating Mythos-class models into tools defenders already run is the fastest way to reach the teams defending hospitals, utilities, financial systems and the software supply chain.